Developers building a customer support agent with Claude have three needs that Anthropic matches to specific resources. For speed, it offers pre-built cookbooks and guides. To improve and evaluate prompts, it points to the Workbench. For optimizing intelligence and cost, it recommends prompt caching. Anthropic groups these under the Claude Developer Platform, which it presents as a single place to build, test and iterate on a deployment and get to production faster.